**If a streaming response from Claude goes quiet halfway through, will my `await foreach` in C# hang forever?**

Not by default. In the Anthropic C# SDK, a stream that has started fails after 5 minutes with no data. This is an idle limit: it concerns silence on the stream once it is under way.

The option that controls it is `StreamIdleTimeout`. You can set it on the `AnthropicClient` itself, or in `WithOptions` when only a particular call, such as one to `Messages.CreateStreaming`, needs a different limit. To remove the limit entirely, set `StreamIdleTimeout` to `Timeout.InfiniteTimeSpan`. With that value the SDK applies no idle limit to the stream.